**`CLAUDE_GATEWAY_DRAIN_TIMEOUT_MS`**

`CLAUDE_GATEWAY_DRAIN_TIMEOUT_MS` is an environment variable on the Claude apps gateway container that sets the drain window, the time open requests get to finish after `SIGTERM` (gateway v2.1.274 or later). Its value is a positive whole number of milliseconds:

```text
CLAUDE_GATEWAY_DRAIN_TIMEOUT_MS=110000
```

On Kubernetes and Amazon ECS, raise it together with the orchestrator's grace period, which is `terminationGracePeriodSeconds` on Kubernetes and `stopTimeout` on Amazon ECS. The grace period must stay at least 5 seconds longer than the drain window.